`inputRequests` is the field of a `tasks/get` response that carries server-to-client requests for a task in the Model Context Protocol (MCP) Tasks Extension. In the example flow of SEP-2663 (created 2026-04-27, Final; a historical record of the accepted design), it is an object whose keys identify requests and whose values each have a `method` and `params`:

```json
"inputRequests": {
  "name": {
    "method": "elicitation/create",
    "params": {
      "mode": "form",
      "message": "Please enter your name.",
      "requestedSchema": {
        "type": "object",
        "properties": { "name": { "type": "string" } },
        "required": ["name"]
      }
    }
  }
}
```